**Q: My workbook is large, and I only care about one tab today. Can the spreadsheet audit in the GL Reconciler plugin be narrowed down, or widened to the whole model later?**

Both are possible. The `audit-xls` skill in the GL Reconciler plugin for Claude audits a spreadsheet for formula accuracy, errors and common mistakes, and it offers three scopes: a selected range, a single sheet, or the entire model. For today, the single-sheet scope covers your one tab. When you audit the entire model, the skill includes financial-model integrity checks, such as whether the balance sheet balances (the plugin's listing abbreviates this as "BS balance").